# Worked example: pausing a document job and picking it up again

A developer runs a Claude Managed Agents (beta) session whose agent has started a workflow run, an execution of a dynamic workflow across many threads, to tag several hundred documents. Each thread saves tags through a custom tool that the developer's client executes. Midway, the developer notices the client is writing to the wrong table.

**First attempt.** They send `user.interrupt` with the `session_thread_id` of the run thread that is making calls. Nothing stops, because an interrupt aimed at a run's thread has no effect.

**Second attempt.** They send `user.interrupt` with no `session_thread_id`. The agent's turn stops, while the run stays open, since no client event ends a run. The events leave it unclear whether the run paused.

**Clearing the pending calls.** Two calls from the run's threads still wait on the client. One asks for confirmation, and the developer denies it to cancel it. The other is an allowed custom tool call, which they cancel by sending a result whose `is_error` is `true` and whose `content` text reads "Cancelled: the destination table was wrong."

**Resuming.** They fix the table name promptly, because a paused run's lifetime might keep passing and the run can end with `timeout_error`. Then they send a `user.message` asking the agent to continue its runs, which the run might have been waiting for.

**Collecting the outcome.** `workflow_run.status_ended` arrives, but no agent turn on the ending notice follows. The developer reads the run's `result` directly. Sending another `user.message` would have been the alternative.